**Q: Containerizing a Zoom Meeting SDK transcription bot. Base image and system packages?**

The Dockerfile in the Zoom plugin's Linux transcription bot guide (anthropics/knowledge-work-plugins) starts from `ubuntu:22.04`. It installs build tools (`build-essential`, `cmake`), eight X11/XCB libraries, the development packages `libglib2.0-dev` and `libcurl4-openssl-dev`, and PulseAudio with its utilities, which the guide uses for headless audio.

```dockerfile
FROM ubuntu:22.04

RUN apt-get update && apt-get install -y \
    build-essential cmake \
    libx11-xcb1 libxcb-xfixes0 libxcb-shape0 libxcb-shm0 \
    libxcb-randr0 libxcb-image0 libxcb-keysyms1 libxcb-xtest0 \
    libglib2.0-dev libcurl4-openssl-dev \
    pulseaudio pulseaudio-utils
```

All of the packages go in through this single `RUN` instruction, before the SDK and the bot binary are copied into the image.